Spacefast's plugin for Claude includes tools for teams, access and transfers. Among those listed in the Claude marketplace, `acceptTeamInvitation` and `addSubTeamMember` concern teams, `approveSpaceAccessRequest` and `checkSpaceGrantAccess` concern access, and `acceptSpaceTransfer` and `cancelSpaceTransfer` concern transfers. "Space" is Spacefast's own term: users connect a Spacefast account to publish and manage their team's Spaces.